# Mend AppSec MCP: Mend.io Security Context Inside Claude

Mend AppSec MCP is a listing in the Claude marketplace that brings application security (AppSec) intelligence from Mend.io directly into Claude. It has two stated purposes. One is to help developers secure software while they are building it. The other is to help security teams understand risk across their organization and act on it.

## Security during AI-assisted development

On the developer side, Mend AppSec MCP adds security to workflows in which AI helps write the software. The listing names four activities that Claude can assist with:

1. Claude can help validate code that was generated by AI.
2. Libraries can be checked before an agent installs them.
3. Developers can investigate findings, meaning the security issues that Mend.io has detected.
4. Remediation, the work of fixing those findings, can draw on the security context that Mend already has about the application.

The first two activities concern code and libraries that are entering an application. The last two concern issues that Mend.io has already detected.

## Intended users and goals

According to the listing, the audience runs "from the individual developer fixing an issue to the security leader managing an AppSec program." It describes the product as putting the right Mend context into the workflow where decisions are being made, and it states four outcomes that this is meant to help teams reach: preventing new risk, resolving existing findings faster, prioritizing what matters, and demonstrating measurable security progress. These outcomes are the listing's own description of what the product aims to do.